**Should I pause all Plugins API writes when I see a `cmek` error?**

*Our automation for Claude Enterprise stops every `POST` and `DELETE` as soon as it hits `cmek_key_network_blocked`. That includes the step that grants a new team access to a plugin. Too cautious?*

For that step, yes. Installation settings, which control who can use an organization-owned plugin, work normally while the customer-managed encryption key is unavailable. These three endpoints can keep running:

```
GET    /v1/organizations/plugins/{plugin_id}/installation_settings
POST   /v1/organizations/plugins/{plugin_id}/installation_settings/{target}
DELETE /v1/organizations/plugins/{plugin_id}/installation_settings/{target}
```

The writes to hold back are plugin creates, version creates, and served-version changes, which return `400` until the key is restored. Deleting a plugin in the library marketplace can also fail with `400 cmek_key_disabled`.